**Does Tasklet run only on Claude, or does it mix providers?**

Only Claude, at the time of Anthropic's case study on the company: every LLM call in Tasklet's product went to a Claude model. Two models were in use. Users working on standard business workflows used Claude Sonnet 4.6. Those tackling complex, multi-step reasoning could step up to Claude Opus 4.6 with extended thinking. The team had prior production experience with every major model family before it made this choice for Tasklet, its cloud-based automation product.